Mei runs a pipeline for a publishing house that uploads manuscripts to the Claude API. She sent names like `drafts/2026/chapter1.pdf`, hoping to keep her folder layout, but the stored record shows only `chapter1.pdf`. A few other uploads came back called `unnamed` followed by an extension.

Both results are how the Upload File endpoint, `POST /v1/files`, treats names. It keeps only the final path component of the form part's `filename`, so directory segments are dropped. When `filename` is missing or empty, the API substitutes `unnamed` and appends the extension that matches the file's stored `mime_type`, if that is known.

To fix her pipeline, Mei makes sure every form part carries a non-empty `filename`, and she tracks folder paths in her own system.